**Briefing: the Android reference map in the Zoom plugin's video-sdk skill**

Anthropic's knowledge-work-plugins repository on GitHub includes a partner-built Zoom plugin for Claude, described as a plugin for planning, building, and debugging Zoom integrations. One of its stated aims is to route users into the right Zoom references without making them read the whole documentation tree first. The plugin's video-sdk skill has a short file for Android developers called the Android Reference Map, stored at this path:

```
partner-built/zoom-plugin/skills/video-sdk/android/references/android-reference-map.md
```

The map names five API areas of the Zoom Video SDK (software development kit) for Android to focus on:

1. Session lifecycle and join context
2. Audio/video helpers
3. Participant/user helpers
4. Share/chat/command channels
5. Raw data interfaces and delegates

Two of the five entries concern helpers, one for audio and video and one for participants and users. Sharing, chat and commands are grouped together as a single entry on channels.

Under the heading "Docs anchors", the map gives two links into Zoom's documentation. Getting started and integration are covered at https://developers.zoom.us/docs/video-sdk/android/, and the API surface index is at https://marketplacefront.zoom.us/sdk/custom/android/index.html.

A crawl summary closes the file. It records 650 reference pages crawled and 23 docs pages crawled, with 22 markdown files persisted from the docs crawl.